A campsite-finder app wants Claude to check availability on park reservation websites and report back. The agent should look things up, and the developer would like to switch off the ability to fill in form fields.

The browser use tool on Claude Platform is declared as one toolset entry, and that entry has no `name`:

```json
{
  "tools": [{ "type": "browser_toolset_20260801" }]
}
```

This single entry gives Claude a group of page-aware member tools, among them `read_page`, `find`, `form_input` and `get_page_text`. They are not listed separately in the array.

To drop one of them, such as `form_input`, the developer uses the toolset entry's `configs` field, which turns individual member tools off. Claude also has clicks and typing in this toolset, so the developer should consider those when deciding what the agent may do.